# Decision guide: your organization's plugin rules in Claude Code

Several Claude Code messages mean that an organization's rule, or the order in which mods run, decided the outcome. Match the message first, then decide what you can change yourself.

**Were you loading your own copy of a plugin?** The message `--plugin-dir copy of "<name>" ignored: your organization requires its own copy` says that Claude Code skipped the copy you supplied with `--plugin-dir` in favor of the one the organization requires. You can still load yours as well: change the `name` field in your copy's manifest.

**Were you turning a plugin off?** If Claude Code answers `Plugin "<name>@synced" is required by your organization and can't be disabled here`, the synced plugin is mandatory for your organization, and you can't switch it off from there.

**Did a skills-directory plugin fail to load?** Look for `won't load as a plugin because your organization's managed settings set "strictPluginOnlyCustomization"`. The block comes from that managed setting.

**Did a hook not run?** The message `hook was skipped. "<mod>" runs first and sent the event on past it.` quotes the mod that ran earlier and passed the event beyond your hook. The next step depends on one check:

- If you listed the quoted mod in `prependPlugins` in your user settings, change that mod.
- If you didn't, ask your administrator.

Of these four, the `--plugin-dir` conflict has a fix in your own manifest, and the skipped hook has a fix in your hands only when you listed the mod yourself.